**Any way to work out the app when there's nothing after `office_agents`?**

*Most rows have a suffix like `office_agents/excel`, but a few don't. I hoped another field would give it away.*

None does. On a local session from the Claude Enterprise Compliance API, `product_surface` identifies the originating product, and the unsuffixed value `office_agents` means the specific app was not recorded. The session came either from Claude for Microsoft 365 (Excel, PowerPoint, Word, or Outlook) or from a Claude add-in for Google Docs, Google Sheets, or Google Slides. The rest of the response cannot separate those possibilities. Give such rows their own category, for example "add-in, app unknown", and do not count them as Claude for Microsoft 365.